**If I click "Yes, and don't ask again" on a Bash command while Claude Code is in a worktree, that approval disappears when I delete the worktree, doesn't it?**

Usually it doesn't. Claude Code saves that rule to the main checkout's `.claude/settings.local.json`, not to the worktree. The approval therefore applies in the main checkout and in every other worktree of the repository, and it remains in place after you remove the worktree where you granted it. Treat the choice as one that covers the whole repository.

There is an exception. On Windows, and in the other cases where Claude Code doesn't use the repository root for saving approvals, the rule stays with the worktree in which you approved it.